Trimming the thinking allowance of an agent on a Claude 4.5 model isn't an option in Claude Managed Agents, and neither is enlarging it for a harder job. The platform sets that number itself and keeps it fixed. The allowance is the token budget of extended thinking, the mode that Managed Agents uses only on Claude 4.5 models. Agents on other models run with adaptive thinking instead, in which Claude determines whether and how much to think.